**Reviewing each script before it runs**

To sign off on every piece of JavaScript Claude writes in Claude Code's experimental Code Mode, require approval for the tool that executes it: add `{"permissions": {"ask": ["REPL"]}}` to `~/.claude/settings.json`. Because the resulting prompt leaves the code out, open the transcript viewer with `Ctrl+O`, expand the **Code** row, and come back with `Ctrl+O` before answering. A subagent's code isn't visible there from the main conversation. Be careful in auto mode: your approval starts even code the classifier would have blocked, and no prompts follow for its read-only commands or project edits.